**Links under srt's Windows profile read grant**

The profile read grant of the Anthropic Sandbox Runtime (srt, Windows alpha) lets sandboxed commands read listed directories of the user's profile, and it does not follow links. Junctions, symbolic links and cloud-only (placeholder) directories are skipped and reported wherever the walk meets them, and nothing is written through one. One exception applies: when a listed directory is itself a link into the profile, such as `.cargo` pointing at `dotfiles\.cargo`, the target is granted in its place, and exclusions beneath it keep their denies. Any other link's target, such as that of a linked `.gitconfig` or `.cargo\config.toml`, stays unreadable until added with `--include`.